**Q: At roughly 10,000 support chats a month, what did Anthropic's automated tuning cost compared with what it saved?**

Anthropic's first search on tau2-bench retail (September 6, 2026) with the Claude API skill's `hillclimb` command had two expenses: $179 USD in evaluation runs and $228 USD in the search's own tokens.

It lowered the agent's token cost from $0.135 to $0.047 USD per task. At 10,000 conversations, that is about $1,350 USD a month before and $470 USD after.

Two limits apply. The monthly figure covers the agent's tokens alone, leaving out the benchmark's simulated user and judge. The measurements also ran on earlier models: the search moved from Claude Opus 5 to Claude Sonnet 5.